An agency account director, Lena, is about to paste a competitor analysis into a client deck. Her analyst produced it with a plugin in Claude, and Lena likes to note in the deck who or what wrote each piece of research.

The plugin was Hermoso Ad Research, and its Claude marketplace listing answers her question. Five kinds of output are written by an AI model run by Hermoso AI: competitor lists, teardowns, research summaries, video breakdowns and policy verdicts. The policy verdicts come from the plugin's check of ad copy against Meta's advertising standards. If Lena's slide shows a competitor list or a teardown from the plugin, the accurate credit is an AI model run by Hermoso AI, and the same holds for any verdict on the client's copy.